Before a Zoom Virtual Agent campaign is placed in a mobile app, its targeting is configured and its bot flow is published. The web behavior is then checked with campaign controls and event listeners. These are the first and second steps of the typical flow that the Zoom plugin, a partner-built Claude plugin in the anthropics/knowledge-work-plugins repository, sets out under the name "Virtual Agent Campaign Web and Mobile Wrapper".